`com.fasterxml.jackson.annotation.JsonIgnore` is the annotation that removes a `public` field or getter from a structured outputs schema derived by the Claude Java SDK:

```java
import com.fasterxml.jackson.annotation.JsonIgnore;

static class Recipe {
    public String title;

    @JsonIgnore
    public String shelfCode;
}
```

The schema for `Recipe` contains `title` but not `shelfCode`. Each class must still define at least one property, so ignoring all `public` members, with nothing else yielding a property, leads to a validation error.